During the replacement of a Claude Enterprise MCP tunnel with the "This is a beta tunnel" banner, cleanup commands can hit the wrong target. The replacement is built beside the old install with Helm or Docker Compose, taken as far as the test tool call, and given a directory of its own. Running a removal in that directory, or typing the replacement's name into one, affects the new tunnel's install. The name reserved for it is `mcp-tunnel-3`.